Kodif, a customer support automation platform that uses Claude in Amazon Bedrock, has its client results reported in an Anthropic case study. Trust Wallet automated 90% of its crypto support tickets with Kodif, and Halo Collar reached 75% ticket automation. The case study also gives a broader range, 65-75% automation, across diverse client implementations. The Trust Wallet figure sits above that range.